**There's `timeout_seconds` and `max_wait_seconds`. Which wins, and does hitting it kill the job?**

The smaller one wins. For async tools in the Claude API, on supporting models, `max_wait_seconds` comes from your wait tool declaration and `timeout_seconds` from Claude's `wait` call. With 600 and 120, you leave the wait call unanswered for at most 120 seconds. If neither is set, no limit exists, so think about adding your own. The API enforces neither value.

Reaching the limit doesn't stop the job. It closes a single wait, and Claude is free to call `wait` again afterward. To abandon a tool call that never completes, you have to end that call itself.